A product designer built a small tool that lists everything filed directly under her project's wiki page. The list shows the written pages, but the whiteboards her team sketched on are missing.

Her tool calls `GET /api/v2/pages/{id}/children`, which returns child pages only. The confluence-api skill's endpoint reference, in Anthropic's claude-tag-plugins repository, marks that Confluence v2 endpoint as deprecated and says to use `/direct-children` instead. The replacement returns direct children of any type, including pages, whiteboards, databases and folders:

```
GET /api/v2/pages/{id}/children          # deprecated, pages only
GET /api/v2/pages/{id}/direct-children   # any type
```

Both endpoints take the same three parameters: `cursor`, `limit` and `sort`. The designer changes the last part of the path, and the whiteboards under her project page are then included in what the endpoint returns.